**Adding `claude_project_id` to a tag report**

`claude_project_id` is a Usage and Cost Analytics API dimension that, added to a grouping by `tags.claude_apps[<key>]`, shows how much of each tag value's cost comes from claude.ai projects. For each value, add up the rows that have a project ID. With the key `cost_code`, the Python SDK argument to `client.beta.organization.analytics.cost.list` is:

```python
group_by=["tags.claude_apps[cost_code]", "claude_project_id"]
```

Check the limits on grouping by `tags.claude_apps` before adding a dimension. Reports with chat and session tags are in beta for eligible Claude Enterprise organizations.